A shipping company routes its parcel-tracking agent, built on `claude-opus-4-8`, through an in-house proxy that reads the system prompt and full history from each request to tag it by department. With the agent on the SDK's beta tool runner, later requests arrive holding only the newest messages.

The tool runner uses a message thread by default. Message threads are a beta feature (header `message-threads-2026-08-12`) whose continue requests omit `system`, `tools`, and earlier turns. The default is turned off when the runner is created:

- Python: `tool_runner(..., thread=False)`
- TypeScript: `toolRunner({ ..., thread: false })`
- C#: `ToolRunner(parameters, tools, thread: false)`
- Go: `BetaToolRunnerParams{DisableThread: true}`
- Java: `ToolRunnerCreateParams.builder().thread(false)`
- PHP: `toolRunner(..., thread: false)`
- Ruby: `tool_runner(..., thread: false)`

Without a thread, every turn uploads the whole conversation again, giving up the smaller requests and steadier time to first token.